**Q: What's the difference between Cowork's Financial analysis and Investment banking plugins?**

One covers baseline analyst work and the other covers deals. The Financial analysis plugin supports what Anthropic calls the baseline workflows every finance analyst needs, from market and competitive research to financial modeling and PowerPoint template creation and quality checking. The Investment banking plugin is aimed at deal workflows, including reviewing transaction documents, building comparable company analyses, and preparing pitch materials. Both are pre-built plugin templates that Anthropic added to Cowork on February 24, 2026, and Anthropic said each was designed with practitioners in the relevant field.